A lumber yard sells boards by the piece, and its Go quoting tool lets Claude total two stacks. The owner's developer wonders whether Claude is told that counts are whole numbers, and whether it sees the field as `A` or `a`.

The answer follows from how the Go SDK's beta tool runner, which runs tools on Claude's behalf, reflects on an input struct. An `int` field turns into a JSON schema property of type `integer`, the property takes its name from the `json:` tag, and fields tagged `required` are collected in the `required` array. This struct:

```go
type CalculateSumInput struct {
	A int `json:"a" jsonschema:"required,description=First number"`
	B int `json:"b" jsonschema:"required,description=Second number"`
}
```

produces this input schema:

```json
{
  "type": "object",
  "properties": {
    "a": { "type": "integer", "description": "First number" },
    "b": { "type": "integer", "description": "Second number" }
  },
  "required": ["a", "b"]
}
```

Claude is given lowercase `a` and `b`, both integers and both mandatory.